An analyst-developer at a retailer wanted to give a reporting agent one extra tool for a single run. He listed just that tool in the request, and the agent could no longer use any of its usual ones.

This is how overrides work in Managed Agents (Claude API, beta). When `POST /v1/sessions` receives `agent` as an `agent_with_overrides` object, the `tools`, `skills` and `mcp_servers` fields are full replacements, not merges. The array provided becomes the whole list. To add one tool, he must send the existing tools plus the new one. An empty array clears the list, and omitting the field preserves the agent's own list.

This body removes all MCP servers for the session and leaves tools and skills as saved:

```json
{
  "agent": {
    "type": "agent_with_overrides",
    "id": "AGENT_ID",
    "mcp_servers": []
  },
  "environment_id": "ENVIRONMENT_ID"
}
```